**Our team lead made a key in the Claude Code workspace that several of us use. She's moving to another company. Are we fine, since it's a workspace key?**

You aren't. The Claude Code workspace is an exception: every key in it is bound to the member who created it, and it stops working when that member is removed from the organization. Once your lead is removed, the key she made goes with her.

You're probably thinking of ordinary workspace API keys, which do continue to work after a user is removed. Stop relying on her key before the removal date, and remember that new API keys are created in the Claude Console, not through the Admin API.